Midway through a campaign, a candle maker asks Claude to make her newsletter as pretty as her Instagram posts. The canva-creator skill in Anthropic's small-business plugin rules this out. It tells Claude that Canva is not used for email rows under any circumstance: no templates, no autofill, no design copies, no asset uploads and no exports.

The skill gives two reasons. Email-template autofill produces placeholder graphics when a template's image slots exceed the available photos, and variation thumbnails fail to render in chat previews. Email graphics are therefore out of scope, and email content is drafted as plain text for the owner to send from her own tool. When an owner asks for a Canva email design, the skill points Claude to `reference/gotchas.md` for the redirect language to use.